**Two routes to skill usage data for Slack channels**

Someone who wants to check how often Claude runs the skills attached in their organization's Slack channels can start from either of two places. One is Analytics. The other is admin settings, by following the Usage links there. Both routes lead to the Skills view in Claude Tag analytics, which Anthropic's changelog announced with a beta label on October 26, 2026.